# Product scenario: adding a "skip thinking" switch to a Claude-powered app

A product manager asks for a settings switch that tells Claude to answer without thinking first. The app calls the Claude Messages API and lets users choose among Claude Fable 5.2, Claude Opus 5.6 and Claude Sonnet 5.5. Engineering has to decide what the switch does for each one.

**Claude Fable 5.2 (`claude-fable-5-2`).** The switch has nothing to send. This model runs adaptive thinking, in which Claude determines when and how much to think, and a request can't turn it off. The same is true of `claude-fable-5-1`, `claude-fable-5`, `claude-mythos-5-2`, `claude-mythos-5-1` and `claude-mythos-5`, so adding any of them wouldn't help. The interface greys out the switch.

**Claude Opus 5.6 (`claude-opus-5-6`).** The switch is greyed out here too, since thinking is always on, just as on Claude Opus 5.5. Among the Opus 5 versions, only Claude Opus 5 (`claude-opus-5`) has an off setting: `thinking: {"type": "disabled"}` at `high` effort or below. Effort is the depth level set in `output_config`.

**Claude Sonnet 5.5 (`claude-sonnet-5-5`).** The switch can work. It removes up-front thinking, the thinking that precedes the response, by sending:

```json
{"thinking": {"type": "between_tools"}}
```

The object carries no other field, and effort must be `high` or below. Sending `disabled` to this model returns a 400 error.

One caveat goes into the help text. A greyed-out switch doesn't mean that Claude Fable 5.2 or Claude Opus 5.6 thinks on every message. Thinking can help with very hard tasks, but in adaptive mode these models can skip it when a request doesn't need it, and that response has no `thinking` block.